Opus 5.5 at low effort with fast mode, prefetch and bigger pages was the chat agent pick in the Claude latency optimization cookbook published November 2, 2026. Fast mode speeds up output, prefetch saves the agent's first lookup, and bigger pages is a change to the agent's lookup loop. On the cookbook's eval, this setting had a p50 (median) time to last token of 2.3 seconds, 96.9% accuracy and a cost of about $0.056 per task. Because latency varies with service conditions, another run may produce different numbers.